Symmetric or asymmetric? One region or several? A junior developer on a pet-adoption matching site has been handed the job of making the AWS key for the site's Claude data and asks a colleague for a checklist to follow.

For customer-managed encryption keys (CMEK), the path in the AWS KMS console is **Customer managed keys**, then **Create key**, after switching to the region for the key. On the configure step, four settings must be selected:

| Setting | Value |
|---|---|
| Key type | Symmetric |
| Key usage | Encrypt and decrypt |
| Advanced options > Key material origin | KMS |
| Advanced options > Regionality | Single-Region key |

The last two sit under **Advanced options**, so that area needs a look before clicking **Next**. The labels step follows, where the key gets an alias, for example `anthropic-cmek`.